Two friends run separate companies, each with its own Claude API organization, and both deploy the same open-source trivia bot with a word-for-word identical system prompt. One wonders whether the other's traffic will warm things up and make her first requests cheaper.

It won't. Prompt caching, which lets the Claude API resume from a previously processed prompt prefix, never shares caches across organizations, even when the prompts are identical. On some platforms the isolation is finer still, and workspaces within one organization have separate caches.

Within her own scope, matching depends on the cache key. That key is a cryptographic hash of the prompt up to the `cache_control` point, so only a request with an identical prompt up to there can access the entry. To get reads, she keeps that prefix exactly the same between her own calls.